How long can the artifacts and outputs of a script persist after Claude runs it to call your tools? The answer on Claude Platform is up to 30 days. Those scripts run in the sandbox containers that also serve the code execution tool, so the 30-day limit on container data covers them. The feature in question is programmatic tool calling, used on `/v1/messages` with the `code_execution` tool (version `code_execution_20260120` or later). It is eligible neither for zero data retention nor for HIPAA.